Amazon Bedrock, through which SK Telecom (SKT) uses Claude, was the focus of considerable performance work. Eric Davis, Head of AI Tech Collaboration Group at SKT, said in Anthropic's case study: "We dedicated a lot of effort with Bedrock in terms of getting the performance there." He added that performance was not only a matter of model accuracy, because throughput and latency had to meet SKT's standards as well.